**Q: I'm drafting my first branding skill and looking at the applying-brand-guidelines example in claude-cookbooks for ideas. How does it break up its rules?**

The SKILL.md of that example skill in anthropics/claude-cookbooks uses eight main sections. Brand Identity names the sample company, Acme Corporation. Visual Standards covers the color palette, typography and logo usage. Document Standards gives rules per format for PowerPoint, Excel and PDF. Content Guidelines covers tone of voice, standard phrases and data presentation. Quality Standards lists checks to make before finalizing and elements that are prohibited. Application Instructions gives steps to follow when creating any document. Scripts lists the helper scripts `apply_brand.py` and `validate_brand.py`. Notes closes the file, saying among other things that the guidelines apply to all external communications and that internal documents may use simplified formatting.